When a team is finished with an agent in Claude Managed Agents and chooses to archive it, the Ruby code needs just the agent's ID. One call performs the archiving and hands back an object, and `archived_at.iso8601` on that object reports the time it happened. That call is `client.beta.agents.archive`, part of the beta namespace of Anthropic's Ruby SDK.

```ruby
result = client.beta.agents.archive(agent.id)
puts result.archived_at.iso8601
```